A complaint was served on Monday, and while opening the file the deputy general counsel realizes that nobody has told employees to preserve their documents. The `/matter-intake` skill in the litigation-legal plugin from anthropics/claude-for-legal treats this as urgent.

During its legal hold step, the skill asks whether a hold has been issued. If the answer is no and litigation is active or reasonably anticipated, it tells Claude to flag the gap urgently and to offer to run this command after intake completes:

```
/litigation-legal:legal-hold [slug] --issue
```

Here `[slug]` is the matter's short identifier, such as `acme-v-us-2026`. The command is offered to her, and it comes after the intake is finished, not in the middle of it. The condition covers reasonably anticipated litigation as well as cases already filed.